**Design note: planning Enterprise custom roles around the move to unified Claude**

*Current state.* Custom roles on Claude Enterprise plans treat Cowork as three capabilities. Cowork grants access to Claude Cowork. Cowork in the cloud moves tasks off the member's computer and onto Anthropic's infrastructure, where they can continue across desktop, web, and mobile. Chat and Cowork unified opens the new unified Claude experience, in which chat and Cowork are combined.

*What changes.* An organization may have a deprecation date for the separate chat and Cowork experience. Admins find it in the email sent to them. Where such a date exists, those three stop being separate role capabilities once it passes. Any custom role member who has Chat in at least one role then has unified Claude with its agentic capabilities. That holds even where Chat and Cowork unified was turned off, or where Code execution and file creation was turned off.

*Why the reach is wide.* Chat is enabled by default on all custom roles, including ones that predate the capability. A role grants it unless someone toggles it off in the role editor.

*Options after the date.* Keeping a member off unified Claude means removing Chat from all of their custom roles, and the cost is that they lose chat access entirely. For members who should keep chat, custom roles can still limit connectors, scheduled tasks, Computer access, and Claude in Chrome.